**Q: I add `distinct_skills_used_count` from `chat` and `sessions` to get a per-user total. Is that sum still complete?**

It may fall short. These two objects sit in `chat_cowork_unified_metrics` in the List User Activity endpoint of the Claude Enterprise Analytics API, and the session rule of November 20, 2026 changed two things.

First, skill and plugin use counted in `sessions`, even on a day when no session took place. Seeing skill use there does not prove that a session happened.

Second, for chats in Chat and Cowork unified that the change had reached, the API did not get the names of some skills that Anthropic did not make, such as your organization's own. `distinct_skills_used_count` could leave those skills out, so your sum across both objects could be lower.